**Two products, two routes to a tunnel**

Whether a team builds on Claude Platform or uses Claude Enterprise decides where it starts with MCP tunnels. A Claude Enterprise customer looks to the separate offering for that product, MCP tunnels in Claude Enterprise. A Claude Platform developer fills in https://claude.com/form/mcp-tunnels to ask for access, because on the platform the feature called MCP tunnels is still a research preview.